**How do I give a Claude Agent SDK subagent a memory source and an extra MCP server?**

Both are optional fields on the subagent's `AgentDefinition`. The `memory` field sets the agent's memory source and takes one of three values: `'user'`, `'project'` or `'local'`. The `mcpServers` field is an array whose entries are either a string that names an MCP server or an object with an inline config. Those servers are added to any that the agent inherits, so the field extends the inherited set. In this TypeScript example, `"my-server"` stands in for your server's name:

```typescript
const agents = {
  "research-assistant": {
    description: "Researches questions across the codebase.",
    prompt: "You research and summarize findings.",
    memory: "project",
    mcpServers: ["my-server"]
  }
};
```

In the Python SDK, the field keeps the spelling `mcpServers`.